**No support implied for a claude-code-playground mod**

"Not an official Anthropic product; no support or maintenance is implied." That notice appears at the end of the README for Blast Radius, the Claude Code mod that pauses risky shell commands and offers Proceed and Cancel buttons. The mod lives in the anthropics/claude-code-playground repository, where it is provided as-is, and the notice refers readers to the repository's root README and LICENSE.